The owner of a board-game café asks a contractor to replace the loyalty app's password form with a button that lets regulars use their Claude accounts, and wants to know whether the work can be done once and then left alone.

Signing in with Claude provides that kind of login, but the contractor can't promise a fixed integration. The feature is a Beta Service, meaning prerelease software. Its endpoints, parameters, and behavior can change while the beta lasts, and it might not be suitable for production use. Anthropic provides it under the customer's agreement with Anthropic, such as the Commercial Terms of Service, and under the Service Specific Terms. Before committing, the café should read those terms, decide whether prerelease software is acceptable for a live loyalty program, and budget for updates if the integration changes.